**Prompt review: trimming a long system prompt for Claude Fable 5**

Priya submitted a system prompt for a coding agent running on Claude Fable 5. Her reviewer left three comments.

**On the list of banned writing habits.** The draft has separate rules against surveying options that will not be pursued, long root-cause explanations, heavily structured pull request descriptions and comments that narrate the next line. Claude Fable 5 can do all four when it is not steered, particularly at higher effort (the setting that trades intelligence against latency and cost). A short brevity instruction works as well as the itemized list. Instruction following on this model has improved enough that most behaviors respond to a brief instruction without each one being named.

**On the long table of when to stop.** The same reasoning applies to checkpoints, the moments when the agent halts for a person. Replace the table with this:

```text
Pause for the user only when the work genuinely requires them: a destructive or irreversible action, a real scope change, or input that only they can provide. If you hit one of these, ask and end the turn, rather than ending on a promise.
```

**On what is missing.** Nothing guards against unrequested tidying or refactoring at higher effort. Add a paragraph that tells Claude Fable 5 to add no features, refactors or abstractions past the task's needs, to ignore hypothetical future requirements, and to do the simplest thing that works well. It can also exclude error handling and fallbacks for impossible scenarios, confine validation to system boundaries (user input and external APIs), and exclude feature flags or backwards-compatibility shims when the code can simply be changed.